# Where member information appears across two Compliance API scopes

The names `read:compliance_user_data` and `read:compliance_org_data` suggest a clean split between people and organizations. On a Compliance Access Key, the scoped credential that Claude Enterprise organizations use for the Compliance API, information about members actually shows up in three places.

**With the user-data scope alone.** `read:compliance_user_data` is required for chats, messages, files, projects, session metadata and transcripts, and user preferences. Its reach is not limited by what the key's creator has viewed. Across every organization the key covers, all chats, files, projects, and session transcripts are readable, even those that the primary owner never saw.

**With the org-data scope alone.** Through the Admin API, `read:compliance_org_data` reads the organization's plugins and plugin marketplaces, including members' personal plugins and the files in them. It also reads connectors and members' connector requests, which are in beta. User IDs come back in these reads, and some contain names and email addresses, so a key without the user-data scope can still identify members.

**Only with both scopes.** Security posture is the current results of most of an organization's security controls, with the attestations that the response shows. `read:compliance_org_data` is enough to read it. The identity of the person who made an attestation, a user ID where the endpoint returns it, needs `read:compliance_user_data` on the key as well.

An integration that displays control results and attestations therefore runs on the org-data scope. Adding the user-data scope to show who attested also opens every conversation in the covered organizations to that key.